The settings file says the feature is off, but the server behaves as if it is on. A developer at a board-game café chain, which runs its reservation agents on self-hosted Claude Managed Agents with Docker Compose, has reread these lines several times:

```
risk_detection:
  serve: false
```

The lines are correct for turning off risk detection on the server. On Docker Compose, however, a `CMA_RISK_DETECTION__SERVE` line in `.env` overrides the settings file, so `.env` is the place to look. If the line is there, delete it and follow the Docker Compose restart step so that the file's `serve: false` takes effect.

One task comes before the restart. Any paused agents that should run again need to be resumed first, using **Resume** on each agent's page, because the console can't resume them after the feature is turned off on the server.